To trim storage, a developer at a translation agency plans to delete last spring's exports of Access Transparency events from the Compliance API's Activity Feed. Those files serve two purposes that justify keeping them.

First, they are valid input to `axt-verify events FILE`, a command of Anthropic's open-source verifier for the transparency log (beta). At any later date it proves that the copies are still committed in the log under its current checkpoint, the latest signed statement of the log's contents.

```bash
axt-verify --org <your organization UUID> events spring-export.json
```

Second, `events FILE` does not re-read the feed, and the scheduled `run` command re-reads only the last 7 days by default. To see whether an older event was removed from the feed or rewritten there, the agency re-exports the same range and compares it with the kept export, which acts as the reference.